Aisha, a platform engineer at a shipping company, finds that a Claude setting in a dispatch channel comes from the Slack workspace level. The identifier that she gets back does not look like the workspace ID that she knows from Slack, and she wonders whether something is wrong.

She is looking at a different kind of identifier. The Anthropic Terraform provider, in public beta, has an `anthropic_beta_claude_tag_slack_channel` data source for Slack channels set up for Claude Tag, and its `sources` block gives the settings level behind each value. The `slack_workspace` level, found under `sources.environment_id`, `sources.guest_policy` and `sources.instructions`, holds one read-only string, `slack_workspace_id`. It is the workspace's identifier and starts with `slws_`.

Slack's own workspace identifier starts with `T`, such as `T0123ABCD`, and appears in `slack.workspace_id`. The `find_one_by` lookup also has a `slack_workspace_id` field, but that field expects Slack's identifier, not the workspace object's `id`.